**Q: My MCP client returned `accept` for a URL elicitation, so the user finished the OAuth flow, right?**

No. In MCP proposal SEP-1036 (created 2025-07-22), `"accept"` means only that the user consented to the interaction. URL mode elicitation sends the user to an external URL, and what happens there takes place out of band. The client has no knowledge of the outcome unless the server sends a completion notification.

The response uses the same three actions as form elicitation: `"accept"`, `"decline"` or `"cancel"`.

```json
{
  "jsonrpc": "2.0",
  "id": 3,
  "result": {
    "action": "accept"
  }
}
```

This describes the design as accepted in SEP-1036, a Final proposal kept as a historical record; the current MCP specification holds the authoritative requirements.